**How much time does the law-student plugin say it takes before the profile is any good, and does it improve after that?**

The cold-start-interview skill of the law-student plugin, in Anthropic's claude-for-legal repository, gives two time frames in the note it has Claude deliver at the end of setup: "Ten minutes of setup gets you a working profile. A month of use gets you one that reads like you wrote it yourself." Both figures are the plugin's own claim. The profile in question is the practice profile, the configuration file built from your interview answers. The same note says the profile gets better as you use the plugins, and it lists ways to tune it, such as asking a skill to write a change or editing the config file directly.